Deciding what to automate next, or supplying agents with grounded context, are the two goals Claude can support when it has access to Scribe. To serve them, Claude reviews automation opportunities that come ranked, looks through mapped workflows, and searches guides and documents kept in Scribe. The connection that enables this is Scribe MCP in the Claude marketplace.